**How to export every Claude Academy enrollment with the Claude API**

The beta List Academy Enrollments endpoint, `GET /v1/organizations/academy/enrollments`, returns members' course progress one page at a time. It works for Claude Enterprise organizations only, excluding those with HIPAA readiness enabled, and is unavailable to Claude Platform (Claude Console) organizations.

1. Get an Admin API key that has the `read:academy` scope, which is the credential this endpoint accepts.
2. Choose a page size with `limit`. Without it, each page holds 20 items, and any value from 1 to 1000 is allowed.
3. Choose a sort. The defaults are `order_by=created_at` and `order=desc`, which puts the newest enrollments first. Setting `order=asc` reverses the direction, and `order_by=updated_at` is the other sort field. Ties on the timestamp are broken by `id`.
4. Collect the `data` array of `BetaAcademyEnrollment` objects, then send the `next_page` token back as `page`. The token is a string or null, and `page` accepts 1 to 1024 characters.

This Python script uses the `requests` library over plain HTTP:

```python
import os
import requests

url = "https://api.anthropic.com/v1/organizations/academy/enrollments"
headers = {
    "anthropic-version": "2026-10-21",
    "Authorization": f"Bearer {os.environ['ANTHROPIC_API_KEY']}",
}
params = {"limit": 1000, "order_by": "created_at", "order": "asc"}
rows = []

while True:
    response = requests.get(url, headers=headers, params=params)
    response.raise_for_status()
    body = response.json()
    rows.extend(body["data"])
    if body["next_page"] is None:
        break
    params["page"] = body["next_page"]
```

Each row has `type` (`"academy_enrollment"`), `id`, `actor`, `course_id`, `course_title`, `status`, `created_at`, `updated_at` and `badge_issued_at`. The prefixes tell the identifiers apart: `acen_` marks the enrollment's `id` and `acco_` marks the `course_id`. Leave room for empty cells in the title column, because `course_title`, the current English title, is null once a course is no longer offered to the organization.